`computer_toolset_20260801` is declared with a single `tools` entry, and that entry has a token price. With the default member tools, such as `screenshot`, `left_click`, `type` and `zoom`, it adds about 4,500 input tokens to a Claude API request, covering the member tool definitions and the tool use system prompt. The figure is about 4,590 on Claude Sonnet 5 and about 4,520 on the other supported models. Billing for computer use follows standard tool use pricing.

```json
{"type": "computer_toolset_20260801"}
```